Presien's data pipeline begins on the machines, where its computer vision models produce a continuous stream of detection events, such as a worker in a blind spot, an excavator operating too close to a boundary, or a vehicle moving without a spotter. Anthropic's case study explains that these events flow to the cloud, where Presien's vision-language model processes them and stores them alongside machine telemetry, company safety policies and government regulations.